A university library runs its catalog backend in Java and its public website in PHP. Both ask Claude for long reading guides, and both contain home-made string buffers that try to rebuild a full reply from live fragments.

The Anthropic Java and PHP SDKs make those buffers unnecessary. Each provides `MessageAccumulator`, which collects all events of a Claude Messages API stream into the complete `Message` object. The names around it differ:

| SDK | Streaming call | Non-streaming counterpart |
|---|---|---|
| Java | `.createStreaming()` | `client.messages().create()` |
| PHP | `->createStream()` | `$client->messages->create()` |

In each codebase, the library opens the stream with the streaming call, which keeps the HTTP connection alive with server-sent events, and builds the result with `MessageAccumulator`. The accumulated `Message` is identical to what the non-streaming counterpart returns.